An energy retailer's forecasting assistant will run on Amazon Bedrock (bedrock-runtime) with Claude Opus 5.6. Its demand model takes minutes, and analysts should be able to keep talking during a run. The team hasn't yet chosen between Converse and InvokeModel.

That choice decides whether async tools are usable. Async tools on the Messages API let an application answer a slow call with a `tool_result` block marked `status: "running"` and deliver the outcome later. On Amazon Bedrock (bedrock-runtime) they are stable but work through InvokeModel only, not Converse, so the team should pick InvokeModel. They also aren't available in AWS GovCloud.

Async tools are stable as well on the Claude API, Amazon Bedrock, Claude Platform on AWS, Microsoft Foundry, and Claude Models on Google Cloud, both Anthropic managed and Google managed. The models offered differ by platform.